**Troubleshooting: odd or missing sign-in entries in the Compliance API Activity Feed**

These cases apply to `GET /v1/compliance/activities` for a parent organization and its linked organizations. "Account-level" means an activity tied to a member's account instead of to one organization.

*A `social_login_succeeded` entry shows `ip_address` `0.0.0.0` and `user_agent` `UNKNOWN`.* Those values are placeholders. The feed substitutes them on account-level activities that were recorded for a member on a domain you have not verified. The same masking sets each `previous_value` and `current_value` to `null` in `claude_user_settings_updated`. Verify the domain and most of the details return.

*Entries for members on an unverified domain exist up to mid-November 2026 and then stop.* The feed could record account-level activities for such members until about 17:00 UTC on November 13, 2026. Those older entries were kept. New ones require a verified domain, and the stretch before verification is not filled in afterward. Remember that subdomains are separate, so `eu.example.com` needs verifying even when `example.com` is done. For a domain like `gmail.com`, which you cannot verify, these activities are not recorded.

*One `claude_user_settings_updated` entry has an `organization_id` and another has `null`.* Both are valid. The entry with an ID belongs to that organization, and the account-level rules do not govern it. SSO sign-ins (`sso_login_*`) are also absent from the account-level list.

*A key restricted to one linked organization finds no sign-in copies for November 2026.* Copies are the per-organization entries made from activities recorded for the parent. They are not backfilled, so activities that predate December 2026 have no copies. A parent organization key with no `organization_ids[]` filter reads original activities.